# Design Note: Communication and Security in MCP Apps

This note covers how a user interface talks to its host under MCP Apps, the Model Context Protocol (MCP) extension for interactive interfaces designed in SEP-1865 (created 2025-11-21). A host is the application that displays the interface a server provides.

## Prior work

Two-way messaging between UI and host predates the extension. MCP-UI, a community project that demonstrated MCP apps built on UI resources, developed the bi-directional communication model, as well as the HTML, external URL and remote DOM content types. SEP-1865 called it a community playground for the UI spec and SDK, and named adopters such as Shopify, Postman, ElevenLabs, Goose and HuggingFace as contributors of critical insights.

## Problems without a standard

SEP-1865 argued that informal approaches left security and auditability patterns inconsistent and allowed each host to behave slightly differently. Servers had no reliable expectation of UI support via MCP. Developers ended up maintaining separate implementations or adapters per host, such as MCP-UI versus OpenAI's Apps SDK.

## Decisions

**Protocol.** The UI iframe and the host exchange messages in both directions over MCP's standard JSON-RPC base protocol. This choice reuses existing MCP infrastructure, such as type definitions and SDKs, in place of the custom message protocol that MCP-UI used at the time.

**Isolation.** Sandboxing the UI's iframe is mandatory.

**Auditability.** Communication between the UI and the host is auditable under the security model.

These decisions describe the design as accepted. Requirements that changed after SEP-1865 was finalized are found in the current MCP specification and its changelog.